**Q: I maintain an MCP server with a tool that returns a whole database schema, and Claude Code truncates it. Can I let a bigger result through?**

Since Claude Code 2.1.91, yes. That release added an override for MCP tool result persistence, controlled by an annotation:

```
_meta["anthropic/maxResultSizeChars"]
```

The annotation's key is `anthropic/maxResultSizeChars`, placed under `_meta`, and it can go up to 500K. It allows larger results to pass through without truncation, and database schemas are the very example that the Claude Code changelog gives. The override has a ceiling: 500K is the most it allows.